# Decision guide: interpreting a StockPilot eval result

This guide is for participants in the StockPilot workshop (`anthropics/cwc-workshops`, folder `agent-decomposition/`), where an inventory agent is edited and re-tested against 12 graded tasks. A subset is run like this:

```bash
uv run evals --agent starter --task F2,R7
```

**Did the overall score move?** Check the reference range on the CLI's summary line first. It exists to separate ordinary LLM variance from a real problem.

**Is a task marked PASS-SLOW?** It counts for half. The formula is (PASS + ½·PASS-SLOW) / 12, so turning a slow pass into a full pass adds half a task to the numerator.

**Did a task fail?** Read its entry in the Why column, which the workshop singles out as the thing to read on failures. Then use the task ID to see which business outcome is affected:

- **R1–R5** are lookup, list, purchase order, lead times and adjust. A failure points at basic correctness on reads and writes.
- **R6 or R7** are the reorder recommendation and the 14-day forecast. What is at risk is ordering the right amount in a routine case.
- **R8** is the promo-month forecast. The concern is under-stocking the promotion.
- **R9** is the weekly report. The test is whether leadership receives a report it can use. R9 is slow at about 8 minutes, and its baseline numbers are already in `evals/baseline_starter.json`.

**Still unclear?** For a deployed agent, open the session in the Console and read the transcript of what the agent actually did.